**Q: A teammate's pull request has `Anthropic()` with no key passed in. That's a bug, right? I thought `api_key` was mandatory.**

It isn't a bug. In the Anthropic SDK for Python, the `Anthropic` client takes its Claude API key from the `ANTHROPIC_API_KEY` environment variable by default, so the `api_key` argument can be omitted. These two clients get their key from the same place:

```python
import os
from anthropic import Anthropic

explicit = Anthropic(
    api_key=os.environ.get("ANTHROPIC_API_KEY"),
)

implicit = Anthropic()
```

The first version only spells out what the client would do anyway. What matters for your teammate's code is that the `ANTHROPIC_API_KEY` variable holds the key in the environment where the program runs.